**My connector is declared in `.mcp.json`, so the `regulatory-legal` setup should give it a ✓, shouldn't it?**

Not on that basis. The `cold-start-interview` skill of the `regulatory-legal` plugin in anthropics/claude-for-legal tells Claude to report ✓ only when an MCP tool call to the connector actually succeeded. A connector that is configured but hasn't been tested is to be marked ⚪, along with a one-line how-to for confirming it.

The skill expressly forbids awarding ✓ from `.mcp.json` declarations alone. Its reason is that doing so "misleads users into thinking something is wired up when it isn't." A ⚪ beside your connector therefore means it is configured but unconfirmed.